Some restaurants have twelve reviews and others have twelve thousand. A dining-guide service bundles all of a restaurant's reviews into one Claude API request to write a summary, and it currently finds out that a bundle is too big only when the call fails and it has to retry with half.

The token counting API answers the question up front. It estimates token usage before messages are sent to Claude, so the service can compare the estimate with the model's context window (the text the model can hold for one request, up to 1M tokens depending on the model) and trim or split the reviews first.

The window also holds the output Claude generates, so the service should leave room for the summary. Without the check, input that alone exceeds the window produces a 400 `invalid_request_error` ("prompt is too long") on every model.